**Worked example: four questions about one agent**

Suppose a team runs an email-drafting agent and notices an action it did not expect. Anthropic's guide "Zero Trust for AI agents" assigns each question the team will ask to a different capability.

*Should the action have been possible?* This is the job of access controls, which prevent unauthorized actions. The team cannot confirm that those controls worked as intended by looking at the controls alone, because that verification depends on comprehensive logging and audit trails.

*What actually happened?* Observability answers this. The same logs and audit trails are what make it possible to investigate the incident or demonstrate compliance. If the team's observability is effective by the guide's standard, it shows what the agent did, why it did it and who authorized it.

*What led to the action?* A log entry describes a single action. Traceability joins the entries into a complete sequence and links the agent's decision back to the original triggering event, which lets the team perform root cause analysis and establish accountability. Auditing would show events on the systems and services that the agent interacted with. Traceability shows the agent's own actions, such as an internal action, a tool call or the spawning of a sub-agent.

*Was it normal or suspicious?* Logs and traces supply the data, but the judgment belongs to behavioral monitoring. To detect compromise, the team has to understand the agent's baseline behavior and identify deviations from it. The guide describes effective monitoring as a move from reactive investigation, like the one in this example, to proactive threat detection.